A session thread spawned by a Claude Managed Agents agent needs an agent to run, and it can get one in two ways. The spawning agent may use a saved agent from its `predefined_agents` list, called a predefined agent. It may also define an agent while spawning the thread, called an inline agent, which is not saved. Both options belong to the subagents setting with `type: "enabled"`, named `BetaManagedAgentsMultiagentSubagentsEnabledParams` in the beta Agents API.